When a plugin marketplace is already published in a public GitHub repository, there is a validation route that does not involve uploading a `.zip` file. Anthropic's Plugins API, which is limited to Claude Enterprise organizations, has two marketplace validation endpoints. The one that takes an uploaded archive is Validate Plugin Marketplace Archive; for the public GitHub case, the endpoint to call instead is Validate Plugin Marketplace Repository.